**Q: How do I pass my own list of questions into `AskUserQuestion`? I want every user of my Claude Agent SDK app asked which team they're on.**

That isn't how the tool works. With `AskUserQuestion`, Claude generates both the questions and the options. Your application's part is to receive them in the `canUseTool` callback, display them, and return what the user chose. To ask users something yourself, such as which team they belong to, ask from your application logic. You can still extend Claude's questions on the answering side: show an extra "Other" choice after Claude's options that accepts text, and send back the user's typed text as the answer instead of the word "Other".